Hackathon season at a bike-sharing company means new Claude Console workspaces appear most weeks. The monitoring lead wants Claude traces from each new workspace automatically, but not from one sandbox where interns experiment. So far she has been adding workspaces by hand.

The Workspaces setting of a Claude API telemetry destination handles this. A destination is the endpoint that receives OpenTelemetry spans from the workspaces it covers, and the setting has three choices:

- **All:** every workspace in the organization, including the Default Workspace and workspaces created later.
- **Selected:** only the workspaces you select.
- **All except:** like All, minus the workspaces you select.

All except fits her case: future workspaces are included and the sandbox is left out. For All except or Selected, a search box appears under the options, and she picks the sandbox there.